**Deciding whether the Desktop Steward plugin fits a task**

A person considering Desktop Steward, a plugin in the Claude marketplace, can check a planned task against what its listing states. Four questions cover the ground.

**Is the job about organizing or locating files?** The plugin includes a component named desktop-steward, meant for working with files and paperwork on the user's computer through Desktop Steward. Its description says to use it for requests such as sorting or tidying a folder, finding duplicate photos, freeing disk space, or finding documents by topic. Someone who asks Claude to sort a crowded folder and pick out repeated photos is making two requests that this description names.

**Is the job about paperwork or messages?** Besides tidying and finding files, the listing says Claude can fill in and sign PDFs, read bank statements and bills, find deadlines, and check messages for scams. A user with a PDF form to complete and a suspicious message to examine has two tasks from that list.

**What happens when an action is risky or turns out to be unwanted?** According to the listing, the plugin asks before doing anything risky, and every change can be undone. A user who dislikes the result of a folder cleanup can, on that claim, reverse it. The listing presents the plugin as a way for Claude to work with files "safely."

**What does the plugin connect to?** Alongside desktop-steward, the plugin includes a connector, itself called Desktop Steward, which connects to relay.desktopsteward.com. The work on files goes through the Desktop Steward app on the user's computer.